`{level}` and `{current}` are the two effort placeholders in the Claude API 400 error that says "effort cannot change when thinking is disabled on this model". `{level}` is the new level that a per-message effort change asked for, and `{current}` is the level that was in effect before it. The message advises using `{current}`, which in practice means taking the per-message change out of the request. The alternative is adaptive thinking, selected by leaving out `thinking` or by sending `{"type": "adaptive"}`.